A developer at a logistics company is building an internal page that shows a readable label beside each colleague's role in the company's Anthropic organization. She wants her lookup table to cover every possible value so that nobody appears with a blank label.

The Claude API's beta Organization API defines these values in a type called `BetaOrganizationRole`. It has nine possible strings:

```
"admin"
"billing"
"claude_code_user"
"developer"
"managed"
"membership_admin"
"owner"
"primary_owner"
"user"
```

Her table therefore needs nine entries. A few are easy to conflate and need separate rows: `"admin"` and `"membership_admin"` are distinct values, as are `"owner"` and `"primary_owner"`, and `"claude_code_user"` is separate from `"user"`. All are lowercase, and the multi-word ones use underscores.